**My Managed Agents session shows `list_cost` with an amount of "250". Did I really burn $250 on one run?**

No, that is $2.50. On a Claude Managed Agents session, `usage.list_cost` has the shape `{amount, currency}`, and the amount is an integer string in minor units, meaning cents. Parse the string and divide by 100 to get dollars. The figure is your consumption priced at public list rates.

The surrounding `usage` object is cumulative for the session and contains:

- token counts
- `server_tool_use`, the web search and web fetch request counts
- `list_cost`, as described above
- `active_seconds`, the time with at least one thread running

Because the values are cumulative, each reading is a running total, and adding successive readings together would overcount.